Before any larger purchase, the controller at a logistics firm wants an exact figure. Henrik, an Owner of the firm's Claude Team plan, has been estimating in a spreadsheet what paying yearly instead of monthly would cost, and he hesitates to click anything in case it commits him without showing a price.

The Team plan's switch from monthly to annual billing shows the amount first. After an Owner or Primary Owner clicks "Switch to Annual" in the Billing settings, or "Switch to Annual plan" on the /upgrade page, a confirmation screen displays the total cost of the upgrade from monthly to annual billing. Henrik can read the total there in place of his own estimate. Clicking "Confirm subscription" is a separate step that comes after the cost is displayed.